**Subdomain rules for `allowed_domains` and `allowed_hosts`**

`allowed_domains`, the allowlist on a web tool in Claude Managed Agents (beta), treats an entry as a domain family: `example.com` matches that domain and every subdomain, and no other domain. `allowed_hosts`, the host list of an environment with `limited` networking, is stricter. There, `example.com` matches that one host and leaves out `www.example.com`. The wildcard form `*.example.com` matches every subdomain but leaves out the bare `example.com`. An entry copied unchanged from the tool's list into the environment's list therefore covers fewer hosts.